**Our CI job already bundles its logs as `logs.tar.gz`. Should I add a step that explodes it into separate uploads for the Claude agent?**

Skip that step. A Claude Managed Agents (beta) agent can take a `.tar.gz` or `.zip` as it is and extract it using bash inside the sandbox. One upload and one mount are enough in the Python SDK:

```python
file = client.files.upload(file=Path("logs.tar.gz"))
resources = [{"type": "file", "file_id": file.id, "mount_path": "/logs.tar.gz"}]
```

The agent finds the bundle at `/mnt/session/uploads/logs.tar.gz`. The mounted archive is a read-only copy, so the unpacked contents go to new paths in the sandbox. On Amazon Bedrock, files reach a session without the Files API upload shown above.